A logistics company wants its dispatch agent to call two tool servers. One is a carrier's hosted service with a web address. The other is a private server for the company's own fleet database. The developer assumes that the private one is out of reach.

Both are MCP servers, meaning servers that offer tools an agent can call, and Claude Managed Agents (beta) supports both situations. It connects to remote MCP servers that expose an HTTP endpoint, which fits the carrier's service. It connects to private MCP servers through MCP tunnels, which fits the fleet database.

The MCP connector is how servers are declared on an agent. Once the agent uses them, each call appears as an `agent.mcp_tool_use` event and each result as an `agent.mcp_tool_result` event.